**Two similar `kubectl` commands, two different entries**

While enabling the egress gateway for self-hosted Claude Managed Agents on Kubernetes, an operator may need the output of both of these commands:

```bash
kubectl get endpoints kubernetes -n default
kubectl get service kubernetes -n default
```

The first gives the API endpoint's addresses and port, and a port other than 443 goes into `egress.gateway.apiServerPort`. The second matters only if Amazon VPC CNI enforces network policy. In that case, its `CLUSTER-IP` is added as a `/32` and the port setting stays at `443`. The addresses go into `egress.gateway.apiServerCIDRs` in `cma-values.yaml`.